A sankey, treemap, map, pie, table, graph, chart or value card can be placed on the result of an Allium Explorer query. In the Allium plugin, which the Claude marketplace lists for querying blockchain data, a request for any of these goes to the component whose job is attaching charts to Explorer queries. That component is `explorer-visuals`.